**On-call runbook: need the complete list of causes when a Claude billing connection's tokens get revoked.**

There are five for a `billing:attribution` connection (one that bills a customer's Claude organization) in Claude Platform OAuth, a Beta Service that might not suit production use. Each also revokes the current access token.

1. The customer unlinked, or your app did.
2. The workspace that the tokens run in was archived.
3. Your app sent one of the connection's tokens to the revocation endpoint, `https://auth.claude.com/v1/oauth/revoke`.
4. A refresh token that an earlier refresh had replaced was sent again more than 30 seconds later.
5. The customer approved a new authorization request for the same user profile with different scopes, and your app exchanged its code. The new connection then replaces the earlier one.